**Meeting the 30-day requirement, by organization type**

How a Claude API organization meets the 30-day retention rule for Covered Models (Claude Opus 5.6 and versions 5, 5.1 and 5.2 of Claude Fable and Claude Mythos) depends on its current arrangement. Under legacy zero data retention (Legacy ZDR), the way to comply is to turn on 30-day retention in the workspace that will call these models. No retention change is needed for an organization that already runs on standard data retention.